**Role targets share scopes with roles in Zoom Phone**

Adding or deleting phone role targets in Zoom Phone uses the same granular OAuth scopes as creating a copy of a role or removing one. Per the Phone Roles table in the Zoom plugin of the anthropics/knowledge-work-plugins repository, adding targets and duplicating a role both map to `phone:write:role`, and deleting targets and deleting a role both map to `phone:delete:role`. Either scope is followed by `:admin` or `:master`.

```
Add phone role targets      phone:write:role:admin
Delete phone role targets   phone:delete:role:admin
```